**`callable_agents` in claude-for-legal manifests**

`callable_agents` is the multi-agent delegation field in the `agent.yaml` manifests of Anthropic's anthropics/claude-for-legal repository. A manifest points to a subagent file:

```
callable_agents: [{manifest: ./subagents/x.yaml}]
```

The deploy script resolves that to:

```
callable_agents: [{type: agent, id: <created-id>, version: latest}]
```

According to the repository, the feature is a research preview that supports one delegation level. An orchestrator can call workers, but those workers cannot call further subagents.